One developer wants an agent to call a function she wrote. Another wants an agent to use an MCP server on a private network without operating a tunnel to it. Claude Managed Agents (beta) covers both cases with one mechanism, a worker running in a self-hosted sandbox. For the first developer, that worker executes her implementation. For the second, it forwards allowed calls to the internal server and posts back the responses. In each case the agent sees what the platform calls custom tools.